After BotFather issues a token, the Telegram channel plugin for Claude Code (research preview) needs that token so messages to your bot can be forwarded to a session. There are two ways to supply it. One is an environment variable, `TELEGRAM_BOT_TOKEN`, which has to be set in the shell ahead of starting Claude Code. The other stores the token in the file `~/.claude/channels/telegram/.env`, and the command that writes it there is `/telegram:configure <token>`.